A code reviewer at a fitness streaming company sees a teammate keep a pointer to a video frame for later and asks how the frame's lifetime is managed. The Zoom Video SDK's frame class, `YUVRawDataI420`, supports reference counting, where code claims a frame while using it and gives the claim back afterward. The raw video capture example in the partner-built Zoom plugin (anthropics/knowledge-work-plugins) lists three methods for this. `CanAddRef()` returns a `bool` saying whether a reference can be added. `AddRef()` adds the reference and also returns a `bool`. `Release()` releases the reference and returns an `int`. In the example, `AddRef()` is called only after `CanAddRef()` returns true, so that the frame survives after the callback:

```cpp
if (data->CanAddRef()) {
    data->AddRef();
}
```

A later `frame->Release()` gives the reference back.